**I pipe `claude doctor` into a script. I heard 2.1.326 restyled the command's output, but I believe the piped form was left alone. Correct?**

Yes. Claude Code 2.1.326 changed how these commands look on a terminal, and piped output keeps its old form, so this change does not alter what your script reads through the pipe.

Five commands were covered: `claude plugin`, `mcp`, `update`, `doctor` and `auth logout`. When their output goes to a terminal, they now mark success, failure and warnings in the same way as one another. Expect `claude doctor` run directly in a terminal to show the new marks while the piped version does not.